# Decision guide: sign-in controls in Claude Desktop v1.49585.0

Claude Desktop v1.49585.0 (2026-09-08) changed three sign-in controls. The first two concern the bundled Microsoft 365 connector on third-party (3P) inference deployments.

**Which token type should Microsoft 365 sign-ins request?** The release added `continuousAccessEvaluation` to the Microsoft 365 entry in `managedMcpServers`.

- Keep the default, `enabled`, for Continuous Access Evaluation tokens. Both OS broker and browser sign-ins request them. They can live up to about 28 hours, yet they are revoked within minutes when an administrator revokes sessions or a tenant network policy stops allowing them.
- Choose `disabled` to stay with standard one-hour tokens on every sign-in path.

**May sign-in fall back to the browser?** `microsoftAuthBroker` gained a `required` option.

- Choose `required` if the refresh token should always be held by the OS sign-in broker. When the broker is unavailable, Microsoft 365 sign-in fails and does not fall back to the browser. The option also removes the token cache left on disk by an earlier browser sign-in.
- Postpone `required` while any device runs an earlier version. Those versions treat it as `disabled`, meaning browser sign-in only, which is the opposite of the intent.

**Is the "Required organization" device policy set?** If so, verify its value before updating. From v1.49585.0 an invalid value was no longer ignored: it blocked sign-in with a configuration error. When users cannot sign in after the update, look for that error in the diagnostic report.